The Enterprise Admin Console gives admins of Claude Desktop on third-party clouds a place to set five things: the inference method, MCP (Model Context Protocol) servers, plugins, users, and role-based access. Anthropic listed these settings when it announced the optional web console in beta on September 8, 2026.